A freelance developer has two client jobs: summarizing one short contract, and auditing a large archive of documents with a mandatory second check on every finding. She wants to avoid paying for heavy coordination where it isn't needed.

In the Claude Agent SDK, a dynamic workflow is a JavaScript script that Claude writes and the Claude Code runtime executes to coordinate many agents. It is the choice over a single agent or subagents in three cases: the task is bigger than one context window, verification should be enforced by structure, or the orchestration itself is worth keeping.

The archive audit meets the first two, so it justifies a workflow. The short contract meets none, and since workflows cost substantially more tokens, a single agent suits it. For the audit she needs `claude-agent-sdk` 0.2.90 or later, which bundles Claude Code v2.1.154 or later.